**How long does it take JAKALA to get a Claude agent live at a client?**

It now takes weeks, according to Anthropic's case study on JAKALA, the Milan-headquartered data and AI company. The timeline shortened with repetition. JAKALA's first production agent needed about a quarter to move from design to live client deployment, and the second took half as long. By the fifth iteration the team had settled on a repeatable pattern, and that pattern now ships new production agents into client environments in weeks. JAKALA builds these production agents on the Claude Agent SDK.